Who actually moves the mouse when Claude automates a desktop? The developer's own application does. Claude asks for a screenshot, a click or some typed text, and the application performs that call in an environment under the developer's control. Anthropic supplies the tool definitions but runs none of the actions. This division of work is what makes the feature a client toolset, and its name on Claude Platform is the computer use tool.